The computer use tool version `computer_20251124` was not accepted by Claude Sonnet 5.5 on two platforms: the Claude API and Claude Models on Google Cloud (Google managed). Anthropic listed this at the model's launch on September 28, 2026, as one of five ways that code written for Claude Sonnet 5 could break on the newer model.